**Q: How do people sign in to Zoom on something like a lobby kiosk or a TV app, where there's no browser to redirect to?**

They go through the device authorization flow. The `zoom-oauth` skill, part of the partner-built Zoom plugin in Anthropic's knowledge-work-plugins repository, assigns this flow to apps for devices without browsers, naming TVs and kiosks as examples. It corresponds to the Device Authorization Grant (RFC 8628) and uses this grant type:

```
urn:ietf:params:oauth:grant-type:device_code
```

The flow is implemented with polling, and `examples/device-flow.md` contains a complete polling implementation. The skill suggests reading the device section of `concepts/oauth-flows.md` before the example, and it sends you to `troubleshooting/common-errors.md` for device-specific errors.